Turning on an API key changes who can reach a Claude Console organization, so the Admin API lists it among its sensitive actions, which by default take a short-lived `org:admin` access token instead of an API key. Picking a different request shape does not get around that rule. It covers `POST /v1/organizations/api_keys/{api_key_id}/enable`, and it equally covers `POST /v1/organizations/api_keys/{api_key_id}` when that request sets `"status": "active"`.